# Case comparison: one 600-token prompt, different Claude models

A recipe app sends the same 600-token system prompt on every call and enables automatic prompt caching, which applies a cache breakpoint to the last cacheable block. With the Python SDK:

```python
client = anthropic.Anthropic()

response = client.messages.create(
    model="claude-haiku-5-5",
    max_tokens=1024,
    cache_control={"type": "ephemeral"},
    system=RECIPE_RULES,  # about 600 tokens
    messages=[{"role": "user", "content": "Suggest a lentil dinner."}],
)
print(response.usage.model_dump_json())
```

Whether this request can be cached at all depends on the `model` line.

| Model | Minimum | Cacheable? |
| --- | --- | --- |
| Claude Haiku 5.5, Claude Sonnet 5.6, Claude Sonnet 5.5 | 512 | Yes |
| Claude Fable 5.2, 5.1, 5 | 512 | Yes |
| Claude Mythos 5.2, 5.1, 5 | 512 | Yes |
| Claude Sonnet 5, Claude Sonnet 4.6 | 1,024 | No |
| Claude Mythos Preview | 2,048 | No |
| Claude Haiku 4.5 | 4,096 | No |

The billing follows from the last column. In a "yes" row, new content written to the cache costs 25 percent more than base input tokens for the 5-minute TTL. A later request that matches the entry pays the cache read rate, a fraction of the base price that isn't the same for every model. Anything left uncached is charged as regular input.

In a "no" row, the whole prompt is regular input. The API returns a normal answer and no error, and the printed usage shows 0 for both `cache_creation_input_tokens` and `cache_read_input_tokens`.

Because the user message varies per call, the app should put an explicit breakpoint at the end of the system prompt, so that later requests find an entry there.